**`$server` is blank when I try to scale down the servers for my self-hosted Claude Managed Agents upgrade on Kubernetes. What now?**

Check that `kubectl` points to the right cluster. The variable should hold the name of your server's Deployment, which is found by its label:

```bash
server=$(kubectl -n cma-server get deployment -l anthropic.com/role=server -o jsonpath='{.items[*].metadata.name}')
echo "$server"
```

Once `echo` prints a name, you can use it to stop the servers. That is the final shutdown step, after the dispatcher is stopped and the sandbox pods are deleted in every environment:

```bash
kubectl -n cma-server scale deployment/$server --replicas=0
kubectl -n cma-server wait --for=delete pod -l anthropic.com/role=server --timeout=90s
```

The second command waits up to 90 seconds for the server pods to be deleted.